**Which roles and failures to test in a Zoom integration**

Host, participant and admin are the three user types a developer should try a Zoom integration with before launch. Invalid tokens and network failures are the two error scenarios to exercise. Both lists are recommendations from the partner-built Zoom plugin for Claude, found in Anthropic's knowledge-work-plugins repository. They appear in the plugin's testing guide as the items "Test with multiple user types (host, participant, admin)" and "Test error scenarios (invalid tokens, network failures)" on the "Before Going Live" checklist.